**Newest figures or a fixed period?**

Two colleagues at a wealth advisory firm send Claude nearly the same request for Amazon's segment revenue. One is preparing for a client call tomorrow and needs the most recent numbers. The other is checking an old memo and needs the figures for the period it covered. Neither prompt says so.

Data freshness belongs in a financial analysis prompt to Claude: specify whether you need the latest available data or specific historical data. The first adviser should ask for Amazon's latest available segment revenue. The second should give exact dates, such as Q1 2023 through Q4 2024. Because not all historical data may be available, the second adviser should also ask Claude first whether that period is accessible.